A stop reason of `requires_action` on an idle Claude Managed Agents session means that the next move belongs to the application. The session shows `stop_reason: requires_action` while it is blocked on a tool event: either a `user.custom_tool_result`, which provides the result of a custom tool call, or a `user.tool_confirmation`, which approves or denies a tool call that paused for approval.